**Lab notebook: managing a Claude Console organization from WSL**

Anil has the admin role and a Windows laptop. These are his notes from getting an `org:admin` access token, the short-lived credential that manages the organization.

**09:10.** Opened Windows Subsystem for Linux (WSL) and installed the `ant` CLI with the script that also serves macOS and Linux:

```bash
curl -fsSL https://platform.claude.com/install/ant.sh | sh
```

Since I'll sign in from WSL, my script has to run in WSL too, so that it finds the sign-in.

**09:20.** I already had a profile here, so I ran `ant profile list` before anything else. The asterisk was next to `default`, meaning that profile is active. Wrote it down, because the admin sign-in will change the active profile and I want to go back afterward.

**09:25.** `ANTHROPIC_API_KEY` was set in this shell. With that variable present, the SDK and the CLI use the key and ignore the token, so I cleared it before signing in:

```bash
unset ANTHROPIC_API_KEY
ant auth login --profile admin --admin
export ANTHROPIC_AUTH_TOKEN=$(ant auth print-credentials \
  --profile admin --access-token)
```

From here on, each call that the SDK or the `ant` CLI makes in this shell carries the exported token, no matter which profile is active.

**Later.** Requests began to come back with 401. The value in `ANTHROPIC_AUTH_TOKEN` is short-lived, and nothing renews it inside the variable. The first thing to try is the `export` command again, which obtains a new token if the old one has expired. I reran it, and the requests succeeded.